An accountant shows spreadsheets to clients over a custom browser meeting tool, but clients see nothing when he starts presenting. The app has no code for displaying someone else's screen.

With the Zoom Video SDK for Web, the viewer's app listens for `active-share-change`. When `payload.state` is 'Active', the partner-built Zoom plugin's example waits 100 ms so the DOM element exists, then calls `stream.startShareView()` with that element and `payload.userId`. When the state becomes 'Inactive', it calls `stream.stopShareView()`. The example picks a video or canvas element by checking `isStartShareScreenWithVideoElement()`.

```javascript
client.on('active-share-change', async (payload) => {
  const stream = client.getMediaStream();
  if (payload.state === 'Active') {
    await new Promise(resolve => setTimeout(resolve, 100));
    if (stream.isStartShareScreenWithVideoElement()) {
      const video = document.getElementById('share-video');
      await stream.startShareView(video as unknown as HTMLCanvasElement, payload.userId);
    } else {
      const canvas = document.getElementById('share-canvas');
      await stream.startShareView(canvas, payload.userId);
    }
  } else if (payload.state === 'Inactive') {
    await stream.stopShareView();
  }
});
```